# Do and don't: harness changes for Claude Fable 5.2

The harness is the code around the model that sends requests, defines tools and returns their results. Two harness changes address common complaints about Claude Fable 5.2: long silences and too many subagents (helpers the model delegates to).

## Prompting updates during silent runs

- **Do** confirm that your platform supports mid-conversation system messages, which this technique requires.
- **Do** treat a tool-calling step as silent when it has no `text` block and no `thinking` block with text, and count consecutive ones.
- **Don't** count while `display` is `"omitted"`. All `thinking` blocks come back empty then, so progress updates are invisible to the counter. Use `"summarized"` or `"updates"` (beta, `thinking-display-updates-2026-08-18` header).
- **Do** place a reminder after the latest tool results once several silent steps accumulate. Send it as a turn-scoped system message with `clear_at: "next_user_message"` (beta, `mid-conversation-system-clear-at-2026-08-21` header).
- **Don't** drop the reminder from `messages` on later requests.

## Editing the subagent tool description

- **Don't** rewrite it unless Claude Fable 5.2 starts more subagents than your tasks need. A plain description, with no other prompt asking for delegation, is likely fine.
- **Do** read the system prompt, skills and agent files first for lines that call for delegation.
- **Do** expect the most benefit where the harness already invites delegation and subagents use a large share of tokens.
- **Do** cover three things in a new description: the cost a subagent adds to the session, the cases where delegating is and isn't worth it, and how to brief a subagent. Adapt them to your requirements.
- **Do** add detail about cost if over-delegation continues, and test the result. In Anthropic's testing at `high` effort, a longer description centered on cost roughly halved the subagent count relative to a shorter one.
- **Don't** change `tools` in a stored conversation. Start a new one.